A Claude API version, selected with the `anthropic-version` request header, comes with a stability commitment from Anthropic. For any given version, two things are preserved: the input parameters that already exist and the output parameters that already exist. Anthropic also states a general rule, which is that it will not break usage that follows the API as documented in the API reference.